RAG for projects covers existing Claude projects as well as new ones. All existing projects automatically benefit from retrieval augmented generation (RAG) when their project knowledge exceeds the context limits, with no setup or configuration required. The condition is a paid plan, since the feature is available on Pro, Max, Ultra, Team, and Enterprise.